Ingrid, who automates spreadsheets for an accounting team, has two Python functions. One, `run_prompt`, produces an output for a test case. The other, `grade_by_model`, is a model grader: it asks an AI model to assess that output. She copies results between them manually.

Claude Academy's course on Claude with Google Cloud's Vertex AI joins them in a test case runner:

```python
def run_test_case(test_case):
    output = run_prompt(test_case)

    # Call the model grader
    model_grade = grade_by_model(test_case, output)
    score = model_grade["score"]
    reasoning = model_grade["reasoning"]

    return {
        "output": output,
        "test_case": test_case,
        "score": score,
        "reasoning": reasoning
    }
```

The function runs the prompt, grades the result and extracts the score and reasoning. Each returned dictionary holds both alongside the output and its test case.